**Setting up the Telegram channel in Claude Code**

Someone connecting a Telegram bot to Claude Code has two setup jobs: storing the bot's token and reviewing the policy on who may message it. Both are handled by one skill in the Telegram plugin, published in Anthropic's claude-plugins-official repository on GitHub. A pasted bot token, a request to configure Telegram, a question about setup or about who can reach the user, and a channel status check are the situations its description covers. The skill is called `configure`, and users can invoke it themselves as `/telegram:configure`.